# Conversations with `ClaudeSDKClient` in the Python Agent SDK

The Python Agent SDK, installed as `claude-agent-sdk`, provides `ClaudeSDKClient` for conversations that span several exchanges with Claude Code. The class works as an async context manager, which means that an `async with` block manages the connection automatically. The block belongs inside a coroutine such as `main()`, started with `asyncio.run(main())`.

Each exchange has two halves. `await client.query(...)` sends the request, and a loop over `client.receive_response()` reads messages up to and including a `ResultMessage`, which ends that response. Repeating this pair inside the same `async with` block continues one session, and the session retains earlier context. In the program below, "that city" in the second question is understood from the first exchange.

```python
import asyncio
from claude_agent_sdk import ClaudeSDKClient, AssistantMessage, TextBlock


async def main():
    async with ClaudeSDKClient() as client:
        for question in [
            "What's the capital of France?",
            "What's the population of that city?",
        ]:
            await client.query(question)
            async for message in client.receive_response():
                if isinstance(message, AssistantMessage):
                    for block in message.content:
                        if isinstance(block, TextBlock):
                            print(f"Claude: {block.text}")


asyncio.run(main())
```

Two type checks narrow the output to Claude's written replies. The first keeps only `AssistantMessage` objects. The second walks `message.content` and keeps only `TextBlock` items, whose `text` attribute holds the words to display. Both classes are imported from `claude_agent_sdk`. A plain `print(message)` in the loop would show every message instead.

The loop should run to its natural end. Leaving it early with `break` can cause asyncio cleanup issues, so a program that finds what it needs partway through should record that in a flag and let the iteration finish.